**`user_id` in Get Connector Usage rows**

`user_id` is an optional string-or-null field holding a tagged user identifier, for example `user_...`. Get Connector Usage, the beta Claude API endpoint that reports per-connector usage for organizations on a Claude Enterprise plan, includes it only when the request grouped by `user_id`:

```
GET /v1/organizations/analytics/connectors?group_by[]=user_id
```

Without that grouping, rows carry no `user_id`. An API key with the `read:analytics` scope is required.